**A Claude Code plugin works but its bundled MCP server doesn't start**

When everything in a Claude Code plugin functions except its MCP server, the server may be waiting on settings. This happens with servers packaged as an MCPB bundle that declares `user_config`: Claude Code leaves the server unstarted if a required setting is still unsaved or if the bundle's validation rejects a saved value. Versions earlier than v2.1.285 did not display a line for this skip. From that version on, the line is `Bundled MCP server "<name>" was not started: it needs configuration`.